**Q: We use Claude Desktop with Bedrock, and I used to learn my login had lapsed only when something failed. Is there any heads-up?**

There has been since Claude Desktop v1.19367.0, released 2026-07-07. For third-party (3P) deployments, that version added a "session expires soon" warning for Bedrock SSO and AWS-profile sign-in. Its purpose is to let you re-authenticate before you hit an error. The warning is a prompt for you to act: when it appears, sign in again while the session is still valid. The release named those two sign-in methods, Bedrock SSO and AWS profile, as the ones covered.